A wedding-planning startup writes its backend in a strictly typed style, and its developer wants to define one struct for the notifications that Anthropic sends when a vendor-research agent changes state. So far she has been guessing at field names from a single log line.

Those notifications are Claude Managed Agents webhooks, and each one arrives as a JSON envelope with four top-level fields. `type` holds the value `"event"`, `id` is the event ID, `created_at` is a timestamp, and `data` is an object describing what happened:

```json
{
  "type": "event",
  "id": "whe_9d5c1f7e...",
  "created_at": "2026-03-18T14:05:22Z",
  "data": {
    "type": "session.status_idled",
    "id": "session_01XYZ...",
    "session_id": "session_01XYZ...",
    "organization_id": "8a3d2f1e-...",
    "workspace_id": "c7b0e4d9-..."
  }
}
```

Her outer struct therefore needs those four members. The payload is thin, carrying only the event type and resource IDs, so her code fetches the resource for its current state. Inside `data`, the `id` field is deprecated in favor of named fields such as `session_id`.